**Three settings whose effect is easy to misread**

Some keys of a self-hosted Claude Managed Agents server do more, or less, than their names suggest.

**A size cap that also flips a switch.** `web_tools.max_content_tokens` (`CMA_WEB_TOOLS__MAX_CONTENT_TOKENS`) limits how many tokens of one fetched page `web_fetch` returns to the model, and it has no default. Adding it has a side effect: `web_tools.enabled` (`CMA_WEB_TOOLS__ENABLED`) defaults to `false`, but defaults to `true` once another `web_tools` key is set. An operator who wants to prepare the cap while keeping `web_search` and `web_fetch` off should state both:

```yaml
web_tools:
  enabled: false
  max_content_tokens: 20000
```

**An off switch that doesn't block.** `git.repository_skills` (`CMA_GIT__REPOSITORY_SKILLS`) is `true` by default, so the server tells a session's agent to look for skills in the `.claude/skills` directory of its repositories. Changing it to `false` removes that instruction and nothing more. An agent that lists the repository's files may still come across a skill and follow it. Because an agent can follow those skills, anyone able to commit to the directory can instruct the agent.

**Length limits counted in characters.** A skill's `SKILL.md` file has a `name` and a `description`, and each field has its own limit. `skills.max_name_chars` (`CMA_SKILLS__MAX_NAME_CHARS`) allows a `name` of 64 characters by default and can be raised to `255` at most. `skills.max_description_chars` (`CMA_SKILLS__MAX_DESCRIPTION_CHARS`) allows a `description` of 1024 characters by default. A 90-character name therefore needs a higher `skills.max_name_chars`, while a 300-character name exceeds the maximum.